# Troubleshooting: unexpected configuration in a TypeScript Agent SDK session

**Symptom: a setting has a value you didn't expect.** Call the alpha function `resolveSettings()`, which computes the merged Claude Code settings and records which source contributed each key.

```typescript
import { resolveSettings } from "@anthropic-ai/claude-agent-sdk";

const { effective, provenance } = await resolveSettings({
  cwd: "/path/to/project",
  settingSources: ["user", "project", "local"],
});

console.log(`Cleanup period: ${effective.cleanupPeriodDays} days`);
console.log(`Set by: ${provenance.cleanupPeriodDays?.source}`);
```

Here `effective` holds the merged result and `provenance` names the supplier of each top-level key. The third property, `sources`, lists each source's raw settings as `{ source, settings, path?, policyOrigin? }` from lowest to highest precedence. The snapshot can differ from a live session: it doesn't run the admin-configured `policyHelper`, doesn't fetch server-managed settings, and returns `permissions.defaultMode` as-is from every tier.

**Symptom: both lines print `undefined`.** Nothing has failed. That output is expected on a machine where no settings file sets `cleanupPeriodDays`.

**Symptom: `PATH` disappeared after you set `env`.** The `env` option of `query()` defaults to `process.env`, and a value you supply replaces the subprocess environment instead of merging with it. Pass `{ ...process.env, YOUR_VAR: 'value' }` to keep inherited variables.

**Symptom: your `env` value isn't the one in effect.** A settings file's `env` block can override what you pass, so check the settings files that the session loads.

**Still unclear?** Set `debug: true` to run the Claude Code process in debug mode, or set `debugFile` to a path. The second option writes the debug logs there and switches debug mode on implicitly.